**Removing a Plugin and all of its versions through the API**

A Claude Enterprise organization that wants a Plugin gone for good, with none of its versions left behind, can have an administrator delete it in claude.ai or can get the identical result from code. The programmatic route is an HTTP `DELETE` request to `/v1/organizations/plugins/{plugin_id}`, the Plugins API endpoint named Delete Plugin. The deletion is permanent and covers all versions. Claude Platform (Claude Console) organizations and those with HIPAA readiness enabled have no access to the Plugins API.